With Argo CD, an Application or an earlier install's namespace may already hold the name you planned for a Claude Enterprise MCP tunnel. Unless you're reusing your files after a compromise, that calls for a new name. So does a tunnel stack already running in the `mcp-tunnel` namespace, or a wish for a different release name. Leave existing installs alone, because a repeated name can replace a stack that is running. The new install name must contain `mcp-tunnel`, and it applies throughout this install only, including as the namespace.